Priya maintains a small web shop's repository and wrote a nightly job that posts a comment on new issues asking Claude to look at them. The comment appears, it tags @claude, and nothing happens.

Her setup uses the Claude Code GitHub Action (anthropics/claude-code-action), and the cause is the account that posts the comment. A workflow's built-in `GITHUB_TOKEN` posts as the `github-actions` user, and that user cannot trigger subsequent GitHub Actions workflows. GitHub blocks this as a security feature to prevent infinite loops.

To fix it, Priya posts the comment with a different credential. A Personal Access Token (PAT) works because it acts as a regular user. A separate app token of her own is the other option. Either one replaces `GITHUB_TOKEN` in the step that comments on the issue or PR.